**Which models and clouds support Claude's citations feature?**

*We call Claude through Amazon Bedrock. I assumed citations was limited to Anthropic's own API and one or two models. True?*

That's not the case. Citations, the feature that returns the document passages behind each of Claude's claims, works with all active Claude models, including `claude-opus-5-6`, `claude-sonnet-5-6` and `claude-haiku-5-5`. It has stable status on each of these platforms:

- Claude API
- Amazon Bedrock
- Amazon Bedrock (bedrock-runtime)
- Claude Platform on AWS
- Claude Models on Google Cloud (Anthropic managed)
- Claude Models on Google Cloud (Google managed)
- Microsoft Foundry

Your Bedrock setup is covered, and so is a later move to Google Cloud or Microsoft Foundry.